Legal and tax professionals who handle complex contracts and tax documents are the users in one case from Anthropic's guide "Building effective AI agents." The platform serving them draws on over 150 years of authoritative content and the expertise of 3,000+ subject matter experts, and the guide says it reaches rigorous accuracy through expert validation. Thomson Reuters runs it on Claude in Amazon Bedrock under the name CoCounsel.